Three nested pieces put a task budget on a Claude API request written in Java. The innermost is the budget, the middle one is an output config that holds it, and the outermost is the `.outputConfig(...)` call on the request. The Java SDK names the inner two `BetaTokenTaskBudget` and `BetaOutputConfig`. Since the feature is beta, `client.beta().messages()` is the path that sends the request.

```java
.outputConfig(BetaOutputConfig.builder().taskBudget(BetaTokenTaskBudget.builder()...))
```